# Why cheaper cache reads raise the penalty for breaking the Claude prompt cache

Two prices govern prompt caching on the Claude API. Writing tokens to the 5-minute cache costs 1.25x the model's input price. Reading them back costs a fraction of the input price, and that fraction differs by model. Dividing the write price by the read price gives the penalty for a broken cache: the factor by which a token costs more when it is rewritten than when it is read.

At list prices, Claude Fable 5.2, Claude Mythos 5.2, Claude Fable 5.1 and Claude Mythos 5.1 read at 0.025x, so the penalty is 1.25 ÷ 0.025 = 50. Claude Opus 5.5 and Claude Sonnet 5.5 read at 0.05x, giving 25. Claude Haiku 5.5 reads at 0.1x, giving 12.5. The lower the read price, the larger the relative loss from a rewrite.

How many tokens pay this penalty depends on where the change falls. The cache compares the request byte for byte in the order tools, system prompt, messages, and everything past the first difference is invalidated. An edit to the system prompt thus reaches the whole message history behind it.

Anthropic's Messages API measurements show multiples of a similar size. On Claude Fable 5.1, Claude Opus 5.5 and Claude Sonnet 5.5, with about 100,000 cached tokens that held the model's first reply and its thinking, a system prompt edit cost about 25 to 50 times as much as the same text in a mid-conversation system message (up to $1.26 USD against up to $0.026 USD). A top-level effort change cost 20 to 40 times its in-message equivalent, reaching $1.02 USD.

The message forms keep the cache. Per-message effort is in beta, and model support varies for both forms.